**`auth.claude.com` in connector sign-in**

`auth.claude.com` receives the developer's sign-in request when a person signs in with Claude (beta) from a connector. That request asks who the person is, and the person approves it on Claude's approval page. It is the inner of two separate requests. The outer one, Claude's request, travels to the developer's authorization server and asks for access to the person's account with the developer.